**`CMA_EGRESS__SWAP_HEADER_NAMES`**

`CMA_EGRESS__SWAP_HEADER_NAMES`, set in `.env` for the Docker Compose stack of self-hosted Claude Managed Agents, names the request headers that may receive a credential's real value from the egress gateway. It corresponds to the server setting `egress.swap_header_names`. By default the gateway uses `Authorization` alone, and any extra headers must be listed together with `Authorization`. Headers are the only place the gateway writes a secret; URLs and request bodies never get one.